A city bus operator's help assistant attaches the complete route and fare guide to every rider's question. Most of each request is that same guide, so the developer has begun deleting chapters to lower the bill, and riders now ask about things that were cut.

Prompt caching in the Claude API suits requests that carry large context. Caching that context can reduce costs by up to 90%, which is a ceiling and not a promise for every request. In the Python SDK, the recommended way to switch it on is one top-level argument:

```python
import anthropic

client = anthropic.Anthropic()
response = client.messages.create(
    model="claude-opus-5-6",
    max_tokens=16000,
    cache_control={"type": "ephemeral"},
    system=route_guide,  # the full guide as a string
    messages=[{"role": "user", "content": "Which bus goes to the stadium?"}]
)
```

The cache matches on the request's prefix, meaning its opening portion. A changed byte in the guide invalidates everything that follows it.